Tomás manages desktops for a design agency and is connecting Claude Desktop to a server that signs in through Google. He has typed `https://accounts.google.com/` into the field for the sign-in server and isn't sure the format is right.

It needs two corrections. On a managed MCP server set to **Bring your own client** in the Enterprise Admin Console, the **Authorization server** field takes a JSON array. The array holds the authorization server's `issuer` value exactly as that server's metadata states it. Google's issuer has no trailing slash, so the entry is:

```json
["https://accounts.google.com"]
```

A Box server would use:

```json
["https://api.box.com"]
```

Tomás adds the brackets and quotation marks and removes the final slash. For any other identity provider, he copies the `issuer` string from its metadata character for character.